**How `tres-request-skill-update` separates similar categories**

`tres-request-skill-update`, the TRES Finance plugin's feedback skill for Claude Code, draws lines between four categories that could overlap. A bug report means something is broken, erroring or producing wrong results. A feature request asks for a capability that doesn't exist yet. An improvement concerns an existing feature that works but could be better in UX, formatting, flow or performance. An MCP / data issue is the TRES MCP returning wrong data, missing fields or behaving unexpectedly.